**Linked billing: the 20 supported model IDs**

Linked billing, in beta on the Claude API, supports 20 models for requests billed to a customer's Claude organization.

| Family | Model IDs |
| --- | --- |
| Opus | `claude-opus-5-6`, `claude-opus-5-5`, `claude-opus-5`, `claude-opus-4-8`, `claude-opus-4-7`, `claude-opus-4-6`, `claude-opus-4-5-20251101` |
| Sonnet | `claude-sonnet-5-6`, `claude-sonnet-5-5`, `claude-sonnet-5`, `claude-sonnet-4-6` |
| Haiku | `claude-haiku-5-5`, `claude-haiku-4-5-20251001` |
| Fable | `claude-fable-5-2`, `claude-fable-5-1`, `claude-fable-5` |
| Mythos | `claude-mythos-5-2`, `claude-mythos-5-1`, `claude-mythos-5`, `claude-mythos-preview` |